Halfway through asking Claude Code to tidy up a documentation site, a technical writer named Grace sees her request fail. She is working in a cloud session, and the screen shows:

```
Authentication error · This may be a temporary network issue
```

The word "authentication" makes her think about signing out and setting up her account again, and she wonders whether to ask a colleague for help first.

In a Claude Code cloud session, the recovery step for this message is to send the message again. As the text says, the cause may be a temporary network issue. Grace resubmits the same request about the documentation site. This fix is specific to this wording in a cloud session; other authentication messages in Claude Code, such as `Login expired · Please run /login`, call for a different step.